**I've seen `open_telemetry` written in two different places in Anthropic Ruby SDK code, once on the constructor and once on a request. Is one of them wrong?**

Both are valid, and they differ in scope. The `open_telemetry:` argument of `Anthropic::Client.new` holds OpenTelemetry settings for the whole client. The `open_telemetry` key inside `request_options:` holds settings for a single call, such as one `client.messages.create`.

```ruby
# whole client
client = Anthropic::Client.new(open_telemetry: {tracer_provider: OpenTelemetry.tracer_provider, traces: {content_mode: :content}})

# single call
message = client.messages.create(
  model: "claude-opus-5-6",
  max_tokens: 1024,
  messages: [{role: "user", content: "Hello, Claude"}],
  request_options: {open_telemetry: {conversation_id: "conv_42"}}
)
```

In this example the tracer provider and content mode are set on the client, while the conversation ID is set on the one request. Watch the nesting: at call level, `open_telemetry` goes inside `request_options:`.